**Q: What are Skills in Claude, and why would a lawyer write one?**

Skills are files containing instructions, scripts and resources that Claude loads dynamically when they are relevant to a task. They package expertise into reusable workflows, so specialized instructions and best practices are stored once and Claude reads them depending on the job. For lawyers, Anthropic's December 2025 article on its own legal team gives a concrete use: Mark Pike and his colleagues write Skills to streamline the review of specific types of documents, from NDAs to third-party vendor agreements. Pike's marketing review skill, for instance, contains the legal team's guidance.